An organization that wants a leaked API key or a stolen sign-in to be much harder to use can accept covered requests only from IP ranges it trusts. This is IP allowlisting, available in beta, and it is enabled with one switch followed by a save. Until that save, access stays as it was. In claude.ai, Claude Enterprise owners open **Organization settings**, then **Organization and access**. Claude Platform admins go to platform.claude.com/settings/security, the Security page of the Claude Console. On either page the switch is labeled **IP allowlist**.